Checkout has been sluggish since the morning release, and Tomás, the engineer on call, is juggling dashboards and commit history while colleagues in Slack report the same symptom. He would like to delegate the digging.

On a Team or Enterprise plan, he can hand it to Claude Tag, which is Claude working in Slack channels. He writes:

```
@Claude can you investigate? Compare latency against this morning's deploy and find what's causing it.
```

With access to those systems configured by an admin, Claude can pull p99 latency from Datadog, diff the deploy against main, reproduce the slow query, and open a pull request with the fix. Other jobs suit it too: reproducing a bug and opening a pull request, turning a thread where a decision was made into a doc, or assembling the current state of a project.